The electrocardiogram (EKG) entry in Section 8.2 of the clinical trial protocol template in the anthropics/healthcare clinical-trial-protocol skill asks writers to specify whether the EKG is for screening purposes only. It also calls for collection and interpretation instructions, such as time points relative to dosing with the study intervention. When a central laboratory analyzes the EKGs, instructions for collection, transmission and archiving are summarized in the protocol and further outlined in the MOP, the study's more detailed companion document. When they are read locally, the protocol states how they are handled, the format (digital or paper) and instructions for local review.